A hotel chain's IT team has a script that ends an employee's Claude sessions when a front-desk laptop goes missing. The developer wants to find those scripted actions later and wonders whether they are logged differently from an owner clicking a button in claude.ai.

They are logged the same way. In a Claude Enterprise (claude.ai) organization, the Admin API's member sign-out request, which is in beta, records each completed sign-out as the event `org_user_trusted_devices_revoked`. The **Sign out everywhere** action on the Members page records that same event. To find it, an owner downloads the audit log export in claude.ai, and the developer searches the export for `org_user_trusted_devices_revoked`. One event name covers completed sign-outs from both the script and the Members page.